"Creating high quality AI outputs in your teaching practice" is a lesson in the Claude Academy course "AI Fluency for K-12 Educators." It has two learning goals. The first is using Description skills, meaning clear and specific communication of what the teacher wants, to guide AI in creating differentiated instructional materials. The second is using Discernment skills, meaning judgment of what the AI returns, to evaluate AI-generated materials for accuracy, reading level and alignment to the teacher's learning objectives.